**`"source": "git"` entries and the revocation workaround address**

A Claude Desktop on 3P plugin marketplace entry with `"source": "git"` needs its own address in the Windows workaround for `CRYPT_E_NO_REVOCATION_CHECK (0x80092012)`. In both commands, replace `https://github.com/` with `https://`, the host name and any port from the entry's `url`, and a closing slash. Run them on each device as an administrator:

```powershell
git config --system http.https://git.example.com:8443/.sslBackend schannel
git config --system http.https://git.example.com:8443/.schannelCheckRevoke best-effort
```

Git gives no warning when the address doesn't match, so check it if the error remains after clicking **Retry** in the **Plugins** page banner.